**Planning meeting notes: a cost-by-environment export for 2,500 daily records**

*Topic.* The developer experience team wants estimated Claude Code cost split by where the tool runs. The data comes from the Claude Code Analytics API (`/v1/organizations/usage_report/claude_code`), which requires Admin API credentials and is available on the Claude API.

*Page size.* A typical day has about 2,500 records. With `limit` omitted, pages hold 20 records and the job needs 125 calls. With `limit=1000`, the highest value allowed, it needs 3. **Decision:** use 1000.

*Cursor handling.* One attendee proposed computing offsets to skip ahead. The optional `page` parameter is a string that takes an opaque token, copied from `next_page` in the preceding response. **Decision:** forward the token untouched.

*Data arriving mid-run.* The worry was that fresh activity could shift rows between pages. The cursor marks where the last record was, and each pagination session keeps a consistent data boundary, which prevents both gaps and repeats. Cursor paging is intended for organizations with many users. **Decision:** add no workaround.

*Grouping columns.* Two dimensions describe the environment. `terminal_type` names the terminal or environment, with values like `tmux`, `vscode` or `iTerm.app`. `is_remote` is a boolean that is `true` for remote Claude Code sessions and `false` for local sessions. **Decision:** group on both.

*Money column.* Cost is reported per model in each record's `model_breakdown` list, for example:

```json
"estimated_cost": {"currency": "USD", "amount": 113}
```

That entry means $1.13, because `amount` counts US cents. `currency` is always `USD`. **Decision:** sum the cents, divide by 100 for display, and title the column "Estimated cost (USD)".

*Scheduling.* Responses include only data older than 1 hour. **Decision:** start the job more than an hour after the UTC day ends.